# Anatomy of a Request in the Anthropic Go SDK

One struct, `anthropic.MessageNewParams`, describes a message request that a Go program sends to the Claude API. Five of its fields cover the common cases.

| Field | What goes in it |
| --- | --- |
| `Model` | A model, such as the constant `anthropic.ModelClaudeOpus5_6` |
| `MaxTokens` | A number, such as `1024` |
| `Messages` | A `[]anthropic.MessageParam` holding the conversation |
| `System` | A `[]anthropic.TextBlockParam` holding the system prompt |
| `Tools` | A `[]anthropic.ToolUnionParam` holding tool definitions |

The system prompt is the set of standing instructions for the conversation. It has its own field beside `Messages`, and its value is a slice of text blocks:

```go
params := anthropic.MessageNewParams{
	Model:     anthropic.ModelClaudeOpus5_6,
	MaxTokens: 1024,
	System: []anthropic.TextBlockParam{
		{Text: "Answer as a museum guide, in two sentences."},
	},
	Messages: []anthropic.MessageParam{
		anthropic.NewUserMessage(anthropic.NewTextBlock("What is a fresco?")),
	},
}
```

User turns come from `anthropic.NewUserMessage`, whose arguments are content blocks. Text is therefore wrapped first in `anthropic.NewTextBlock`. The same constructor also takes a `[]anthropic.ContentBlockParamUnion` of tool results, expanded as `anthropic.NewUserMessage(toolResults...)`.

Two methods accept the finished struct, and they report failure differently:

```go
message, err := client.Messages.New(context.TODO(), params)

stream := client.Messages.NewStreaming(context.TODO(), params)
```

`New` has two return values, the message and an error. `NewStreaming` has only one, the stream, and any error is retrieved from it with `stream.Err()`. In both signatures a context comes first. The SDK's cancellation is context-based, so the context passed there is the handle for cancelling the call, and `context.TODO()` serves as a simple starting value.